Some workloads can absorb a score that is 1 to 3 points lower if each task becomes much cheaper. Anthropic recorded that exchange with Claude Fable 5 on four benchmarks (WideSearch, DeepWideSearch, BrowseComp and GDPval), where the saving ran from one third to one half of the cost per task. The configuration behind it was the `low` effort level, which a developer chooses per request on Claude Platform. Try it on your own evaluation before adopting it, because other models and tasks may lose more.